**Reading and changing a user profile's Google data controls from Go**

A Go program that needs to see or modify the Google data controls on a user profile works against one endpoint, /v1/user_profiles/{user_profile_id}/providers/google/data_controls, where GET reads and POST writes. The Anthropic Go SDK exposes both operations in its beta namespace and hands back an `*anthropic.BetaGoogleManagedDataControls` either way. The read is `DataControls.Get` and the write is `DataControls.Update`, both found under `client.Beta.UserProfiles.Providers.Google`.

```go
client.Beta.UserProfiles.Providers.Google.DataControls.Get(ctx context.Context, userProfileID string, query anthropic.BetaUserProfileProviderGoogleDataControlGetParams) (*anthropic.BetaGoogleManagedDataControls, error)
client.Beta.UserProfiles.Providers.Google.DataControls.Update(ctx context.Context, userProfileID string, params anthropic.BetaUserProfileProviderGoogleDataControlUpdateParams) (*anthropic.BetaGoogleManagedDataControls, error)
```